The next-steps decision tree is how the vendor-agreement-review skill in Anthropic's claude-for-legal commercial-legal plugin tells Claude to close a review, following the `## Outputs` section of the plugin's CLAUDE.md. It has five default branches: draft the X, escalate, get more facts, watch and wait, and something else. These are a starting point, not a lock-in, and Claude is to customize them to what the skill just produced. The lawyer picks the branch.